# Forum answer: "I pinned an older API version and my prefill still fails"

**Question.** My product tagger ran on Claude Sonnet 4.5 and ended `messages` with an `assistant` message containing `{` to start the JSON. I switched to the recommended replacement model and now get a 400 error. Going back to an earlier API version changed nothing. Why?

**Answer.** That trailing `assistant` message is a prefill: text you write and place last so that Claude continues it. The Messages API decides whether to accept one by looking at the model, and the API version plays no part. Claude 4.5 and earlier models take a prefill. Every other model answers with a 400 error, and that includes the recommended replacements for both Claude Sonnet 4.5 and Claude Opus 4.5.

Reverting the model may not be possible either. Claude Sonnet 4.5 is retired on Anthropic-operated platforms, and a retired model fails all requests, prefilled or not. Claude Opus 4.5 is deprecated on those platforms. Partner-operated platforms set retirement schedules of their own, so check the status where you actually run.

Delete the `assistant` message so that the array ends on a `user` message, then pick a technique by what the reply must look like. You want JSON with a known shape, so use structured outputs, which make the response follow a schema that you supply. For a tag field, list the permitted tags in an `enum` to hold the value to those options. One exception applies: on Claude 5.5 and earlier models, capitalization isn't covered by that restriction. If you wanted a different format, or only wanted to drop a preamble, you would write an instruction in the request's `system` field and check the returned text in code.